After upgrading a laundromat's SMS helper from Claude Opus 4.8 to Claude Opus 5, the developer noticed that `cache_creation_input_tokens`, always `0` before, had become nonzero. Nothing but the model had changed.

The helper's roughly 800-token system prompt already carried a prompt-caching marker, which asks the Claude API to store the prefix for reuse:

```json
"system": [
  {"type": "text", "text": "<about 800 tokens of instructions>", "cache_control": {"type": "ephemeral"}}
]
```

Opus 4.8 caches only prefixes of at least 1024 tokens, so the marker had silently done nothing. Claude Opus 5 halves that minimum to 512 tokens, and prompts that were previously too short now create cache entries with no code change. The new numbers are expected behavior. Each write to the default 5-minute cache is billed at 1.25× the base input price, and later requests with the identical prefix read it at a discount.